Dana heads the security team at a retail chain and has written new rules for blocking prompts to Claude. She worries that switching them on for all staff in a single morning could stop legitimate work if a rule turns out to be too strict.

Her company is on Claude Enterprise, where inference hooks send each governed prompt to an AI security server and wait for an allow or deny verdict before inference starts. Enforcement does not have to begin everywhere at once. Inference hooks come with three controls: shadow mode, a rollout percentage, and role exclusions. Anthropic describes these as letting an organization turn enforcement on at its own pace. Since a denied request never reaches the model, Dana can plan her launch around those three controls and widen enforcement on her own schedule.